**We have a huge monorepo, and Claude Code keeps pulling in CLAUDE.md instructions written by teams I have nothing to do with. I can't go deleting their files. Any way to ignore them?**

Use the `claudeMdExcludes` setting. It exists for this situation: a large monorepo where other teams' CLAUDE.md files get picked up, and you want Claude Code to skip them.

Those files show up because of how discovery works. Claude Code loads CLAUDE.md files from your working directory and the directories above it at launch, and it loads those in subdirectories once Claude reads, writes, or edits another file there. Everything discovered is concatenated into context, so another team's instructions end up next to yours unless `claudeMdExcludes` skips them.